For a feature request that won't be built, the `/draft-response` skill in Anthropic's customer-support plugin provides a template that first acknowledges why the capability would be valuable to the customer. It says the feature isn't planned in the near term and gives an honest, respectful primary reason, for example that it serves a narrow use case or conflicts with the architecture direction. The message then offers alternatives or workarounds, notes that the request is documented in the feedback system, and asks whether any of the alternatives would work.